**Background summarizer keeps costing us the model's earlier reasoning**

*We run long agent sessions on the Claude API and swap old turns for our own summary in a background job. I assumed any history trimming means losing the thinking. True?*

No. On-demand compaction, a beta named `compact-2026-09-04`, is the append-only route for background compaction and for keep-tail compaction (summarize old turns, keep recent ones). Thinking in the kept turns stays valid. You request it with this field:

```json
"compaction": {"type": "summarize"}
```

This form exists on the Claude API, Claude Platform on AWS, Google Cloud Vertex AI, Microsoft Foundry and Claude in Amazon Bedrock (`bedrock-mantle`). Models differ by platform: treat it as unavailable for Claude Fable 5.2, Claude Mythos 5.2 and Claude Mythos 5.1 on Amazon Bedrock.